Before each run, a game studio's quest-design agent measures its request. The request carries the studio's own functions for reading lore files, plus the advisor tool. Measuring succeeds, but the developer is unsure how much of the run the number describes.

On the Claude API, token counting (`messages/count_tokens`) supports client tools, such as those lore functions, and it supports the advisor tool. The advisor tool is the only server tool it accepts. A request that includes any other server tool, such as web search or code execution, returns an error.

With the advisor tool present, the count covers the executor's first sampling call only. The `input_tokens` value therefore describes the opening call and is not a total for the run. After the request goes to the Messages API, the response's `usage` object reports the tokens used.